**Q: I've been deleting old Claude chats by opening each one, and I have about thirty left. That's the only way on Pro, right?**

It isn't. Claude's consumer products, such as Free, Pro and Max, let you delete multiple conversations at once:

1. Go to Recents by hovering over the left side of the window and selecting "View all".
2. Hover over a conversation you no longer want and check the selection box that appears, then repeat for the others.
3. When all the unwanted conversations are checked, click "Delete Selected".

With this method you pick your thirty chats from the Recents list instead of opening each one and deleting it from its name at the top of the screen.